`escape_detected_at` is a field that the `ncr-writeup` skill in Claude for Manufacturing stamps on a nonconformance report (NCR) when containment first places parts at or past a customer. It marks the start of the escape-to-RFQ window, the span from escape detected to a request for quote being issued. The moment is not the same as `found_at`, and it cannot be reconstructed afterwards. The `root-cause-capa` skill carries the value forward onto the supplier-caused flag.